**Q: Shoppers abandon my Big Cartel cart. Which Claude plugin skill handles that, and what data does it use?**

The skill is `audit-big-cartel-cart-and-checkout`, part of the BigCartel Sales & CRO Skills - Automations.app plugin in the Claude marketplace. Its listing says it diagnoses cart or checkout drop-off, meaning shoppers leaving before they finish an order. It draws on two inputs: public storefront signals and funnel data that the merchant supplies. The funnel numbers come from you, while the storefront signals are public. The stated aim is to reduce surprises in three areas, which are shipping, product variants and payment.